Suppose you put `{"agentPushNotifEnabled": true}` in a Claude Code settings file, yet sessions under your Remote Control server send no phone notifications. Sessions run under a `claude remote-control` server take this preference from your account instead of from that key. The account value is changed through **Push when Claude decides** in `/config`, used from a terminal Claude Code session. A toggle that already looks right needs to be changed and then restored, which makes Claude Code save the value to the account.